At Emeka's telecom employer, the identity provider (IdP) sits behind a proxy that rewrites its host name. The issuer name differs from the address where the Claude apps gateway can actually fetch the provider's metadata, so setup stalls.

Normally the gateway derives the location of the OpenID Connect discovery document from `issuer`, at `/.well-known/openid-configuration`. The optional `discovery_url` field in the `oidc` block of `gateway.yaml` tells it to fetch the document from a given URL instead, and it is intended for IdPs behind a proxy that rewrites the issuer host. The URL's path must contain `/.well-known/`.

```yaml
oidc:
  issuer: https://sso.example.com
  discovery_url: https://idp-proxy.example.com/.well-known/openid-configuration
```

`issuer` remains a required field alongside it.